# Scenario: opening, naming and returning to Claude Code sessions

Marco was a Pro plan subscriber who worked on two computers in April 2026, both running Claude Code 2.1.92 (April 4, 2026). Three situations in his week each touched a recent change.

## Telling the machines apart

His Remote Control sessions carried names that began with each computer's hostname, in the pattern `myhost-graceful-unicorn`. Version 2.1.92 had made the hostname the default prefix. When he preferred a project name at the front, he overrode the default with this flag:

```
--remote-control-session-name-prefix
```

## Opening a session from a link

Marco kept a deep link, a `claude-cli://open?q=` URL with a prompt in its query, for a recurring task. The prompt had two instructions on separate lines:

```
claude-cli://open?q=List%20changed%20files%0ADraft%20a%20commit%20message
```

The link worked because 2.1.91 (April 2, 2026) had added multi-line prompt support to these deep links. Before that release, the encoded newline `%0A` was rejected.

## Coming back after a break

Returning to a long session after the prompt cache had expired, he saw a hint in the footer. It gave a rough count of the tokens that his next turn would send uncached. This hint was added in 2.1.92 for Pro users.

To look further he ran `/cost`. For subscription users such as Marco, 2.1.92 had added two breakdowns to that command: one per model and one for cache hits.